**Q: I'm building an internal form that lets teammates configure agents for Claude Managed Agents. What inputs does it need, and which ones get the "required" asterisk?**

Give the form nine inputs and put the asterisk on two. In the Claude Managed Agents beta, `name` (a human-readable name) and `model` (the Claude model that powers the agent) are required. The other seven are optional:

- `system`: the system prompt for behavior and persona
- `tools`: pre-built, MCP and custom tools
- `mcp_servers`: MCP servers for third-party capabilities
- `skills`: domain-specific context
- `multiagent`: handing work to other agents
- `description`: what the agent does
- `metadata`: your own key-value pairs